**`async_tools`, `asyncTools` and `AsyncTools`: when to omit the field**

`async_tools` is the field for async tools on a request that creates a session in self-hosted Claude Managed Agents. Java and PHP spell it `asyncTools`; C# and Go spell it `AsyncTools`. Async tools are available when the server's inference provider is `anthropic`, `bedrock`, `vertex`, or `foundry`. There are two cases in which the field should be left out of session creation: when the provider is `gateway`, meaning your own model gateway, and when running in AWS GovCloud.